**Pre-launch checklist for a Managed Agents team**

Run through these five checks before shipping a coordinator on Claude Managed Agents (beta). The coordinator is the agent whose `multiagent` field, of type `multiagent_20261001`, lists a roster of agents that it can spawn as subagents, each in a child thread.

**Are all roster names distinct?** Names must be unique across the roster. The `{"type": "self"}` entry is shown under the coordinator's own name, so include that name in the comparison. Rename any agent that is literally named `self`.

**Does the `system` prompt contain a delegation policy?** Look for four answers: which work goes to which agent, how many subagents run at a time, which work the coordinator retains, and which jobs are too small to hand off.

**Is the workflow trigger written down?** Dynamic workflows, which let the coordinator start a workflow run for work with many pieces, are active unless `workflows` is `{"type": "disabled"}`. The recommended setup leaves them on and adds a `system` prompt line naming the tasks that start a run. Disable them if the user has declined workflows or asked for low cost.

**Does every web allow-list sit inside the coordinator's?** Compare each roster agent's `allowed_domains` for `web_search` and `web_fetch` with the coordinator's list. Disjoint lists are easy to miss, because the tool stays present while every call fails with `url_not_allowed`.

**Will the session stay within 25 child threads?** That is the ceiling per session, and a thread that has finished its task and gone idle still counts. A session that handles ten tickets with three new subagents each would need 30 threads, so plan to archive finished threads along the way.